# Questions and Answers: Claude Sonnet 5 Beside the Current Lineup

*Do current Claude models offer more room than Claude Sonnet 5?*
No. Claude Fable 5.2, Claude Opus 5.6, Claude Sonnet 5.6 and Claude Haiku 5.5 all match it, with 1M tokens of context and 128K tokens of output on the synchronous Messages API.

*How do base prices compare?*
Per million tokens, input then output: Claude Fable 5.2 costs $8 / $40, Claude Opus 5.6 costs $4 / $20, both Sonnet models cost $2 / $10, and Claude Haiku 5.5 starts from $0.10 / $0.50.

*Which models always think?*
All five use adaptive thinking, in which the model chooses how much to think, guided by the `effort` parameter. It is always on for Claude Fable 5.2, Claude Opus 5.6 and Claude Sonnet 5.6. Claude Haiku 5.5 and Claude Sonnet 5 are listed as adaptive without that qualifier, and Claude Sonnet 5 has it on by default. Extended thinking, set manually through `budget_tokens`, is a mode of earlier models.

*What effort applies on the Claude API when none is set?*
Claude Fable 5.2 and Claude Sonnet 5 default to `high`. Claude Opus 5.6, Claude Sonnet 5.6 and Claude Haiku 5.5 default to `medium`.

*Whose knowledge is most recent?*
The measure is the reliable knowledge cutoff, the date through which knowledge is most extensive and reliable. Claude Opus 5.6 and Claude Sonnet 5.6 reach Oct 2026. Claude Fable 5.2 and Claude Haiku 5.5 reach Jun 2026. Claude Sonnet 5 is earliest at Jan 2026, which is also its training data cutoff.